**Q: Turned my Claude telemetry destination back on, but `last_error` still shows the old failure. Did the re-enable not work?**

An old error there doesn't show that the re-enable failed. In the Claude API (beta), posting this body to `/v1/organizations/telemetry_destinations/{destination_id}` starts deliveries to the OpenTelemetry destination again:

```json
{"state": {"type": "enabled"}}
```

Enabling doesn't reset `delivery_health`, the part of the destination object that holds `last_error`, `last_error_at` and `last_success_at` under `traces`. Those values can therefore still describe the time before you re-enabled it. To confirm the change, check that `state.type` is `enabled` in the response, and look at `last_error_at` to see when the error was recorded. Spans produced while the destination was disabled aren't delivered later.